Before an incident's cause or fix is declared, the actual state should be checked directly, for instance in the deploy system, the flag service or a live metric. A reader should also be able to test a finding independently, so each one carries a query or link to run. Both requirements are instructions that the claude-tag-oncall plugin, which handles oncall work for @Claude Tag in Slack, gives to Claude.